"12 requested · 9 populated · 3 null (2 not mentioned, 1 redacted)" is a sample summary in which twelve fields were asked for, nine received values and three came back null, with the parentheses sorting those nulls by reason. Claude is told to write a line in this form, called the completeness line, under the review table in clinical-note-extract, the skill for extracting variables from clinical notes in the healthcare plugin of Anthropic's GitHub repository anthropics/healthcare.